`subagents.inline_agents` and `workflows` both default to enabled when a Claude Managed Agents (beta) agent migrates from `coordinator` to `multiagent_20261001`. The first lets the agent define subagents itself, and the second lets it start workflow runs. Set either to `{"type": "disabled"}` in the migration update to keep it off:

```json
{
  "multiagent": {
    "type": "multiagent_20261001",
    "subagents": {
      "type": "enabled",
      "predefined_agents": [
        { "type": "agent", "id": "agent_01J8XkN5uT3vHpLqRfWdY2" }
      ],
      "inline_agents": { "type": "disabled" }
    },
    "workflows": { "type": "disabled" }
  }
}
```

Disabling `inline_agents` with no agents listed fails with a 400 error. An agent with an advisor and no subagents should disable `subagents` instead. Amazon Bedrock lacks this type.